**Q: The Claude for Government setup wizard doesn't treat single sign-on as required, so we can skip it and let staff use emailed links like I do, correct?**

No. **Connect single sign-on** isn't a required step in the tenant setup wizard, but members can't sign in until you connect it. Before single sign-on is connected, only tenant administrators and Primary Owners can sign in, using the single-use link that the sign-in page emails on request. Once it is connected, people sign in from a Claude app or the web portal, and Claude for Government sends them to your identity provider. After connecting, use **Test sign-in** on the Single sign-on step to check that it works.